**Managed settings with invalid entries in Claude Code**

Managed settings are the Claude Code settings an organization deploys through a `managed-settings.json` file, an MDM policy, or server-managed settings. When they contain invalid entries, Claude Code keeps enforcing the rest of the file. Some keys fall back to a stricter value and stay there until the entries are fixed. This behavior covers invalid entries only: a managed settings document that isn't valid JSON is a separate case, listed as "Managed settings document could not be parsed".